**Letting through an action that Claude Code's auto mode blocked**

Auto mode in Claude Code can block an action, and Claude may then stop without having done it. Claude Code 2.1.347, dated December 14, 2026, added a prompt at that moment so you can permit the action. If the blocked action is a command and you are in the terminal, you choose how long the permission lasts. Press `ctrl+x o` for a single run, or press `ctrl+x y` to allow it always.